**Why a role plugin for Claude benefits from tailoring**

A plugin written for a whole job function starts out generic, without any one company's tools, terminology or processes. Anthropic says as much about its own collection: a plugin gains a great deal of usefulness once it is fitted to the way a particular company really operates. A plugin, in this sense, is a bundle of skills, connectors, slash commands and sub-agents that makes Claude a specialist for a role. The claim appears under the heading "Making Them Yours" in the README of the GitHub repository anthropics/knowledge-work-plugins.